**Q: What happens to an `always_ask` tool call if my agent has no approval callback at all? It runs unattended and I never wrote one.**

The call is denied unless a `PermissionRequest` hook allows it. In the TypeScript Agent SDK, `permission_policy: "always_ask"` on an in-process MCP tool (Agent SDK v0.3.301 or later, Claude Code v2.1.301 or later) normally sends the call to the `canUseTool` callback or the `permissionPromptToolName` tool. That denial rule applies when you omit both of those options, and also when you set `permissionPrompts` to `'none'`. It covers only calls that still need approval, so a call already approved earlier, for example by a mod in a loaded plugin, isn't affected.